Anthropic loses access to a working Amazon S3 bucket when a Terraform apply removes the IAM roles that it depends on. In Enterprise Frontier Safeguards (beta) customer-owned storage, this happens if a setup file that creates seven roles is applied in the Terraform folder of a setup whose roles have fixed names. Check the names to see whether you are affected. A setup that already passed **Test setup** in the Claude Console and has roles such as `anthropic-efs-ingest` should stay unchanged, along with its storage destination.